A script built on one legacy Claude reporting route won't carry over to the other product. If it sends an Analytics API key on behalf of a Claude Enterprise (claude.ai) organization, its legacy option is the cost and usage endpoints of the Claude Enterprise Analytics API, which Claude Console organizations can't use. If it sends an Admin API key or another Admin API credential for a Claude Console (Claude Platform) organization, its legacy option is the Usage and Cost API, which is closed to Claude Enterprise.